"Learn to work agentically" is a section of AI Fluency for Scientists (beta), a Claude Academy course. It explains that in a chat you direct every step, so the AI saves you time only while you are there. It then shows how to hand over a whole workflow and how to know whether the result can be trusted. Learners finish with a tested skill that does part of their work the way they would, and an agent that reports on their field every week.